An IT analyst at a university press has been asked for a list of existing Claude and Claude Console accounts tied to the press's email domain. Her manager wants a spreadsheet, and a colleague wants a file to feed into a script. She was about to copy details from the screen by hand.

No copying is needed. The "Domain memberships" view shows the existing Claude and Console accounts associated with an organization's verified domains, and its details can be downloaded in CSV or JSON format. CSV suits the manager's spreadsheet, and JSON suits the script. To reach the view, she opens Organization and access in Claude (claude.ai/admin-settings/organization) or Identity and access in Console (platform.claude.com/settings/identity), then clicks "Domain memberships" in the Domains section.